**Connect** can appear on the card for a tunneled MCP server in the Claude Console, and so can **Needs vault**. During the MCP tunnels quickstart for Claude Platform (research preview), neither one calls for action. The reason is specific to the quickstart: its sample MCP server, the `hello-mcp` container, requires no authentication. Leave the card alone, select an environment and finish with **Create session**.